**Listing a remote server by URL in Anthropic's directory**

A developer who runs a remote MCP server so that Claude users can reach their app or data can list it with the server's URL and without a repository. This differs from a plugin bundle, which comes from a GitHub repository. Each such submission covers one remote server, and people connect to it from the directory at claude.ai/directory. The option to choose in the developer portal is **MCP connector**.